Someone who wants to turn a trading idea into a systematic strategy for crypto perpetual futures (perps) on Hyperliquid, and then test it against history, can do that work with Claude through a marketplace plugin. The plugin is Keel, and its page is claude.com/marketplace/plugins/keel. Building strategies and backtesting them are the two jobs named in its tagline, and Hyperliquid perps are the market it covers.